**Decision guide: exempt the MCP tunnel client or inspect all connections?**

When the HTTP forward proxy in front of a Claude Enterprise MCP tunnel intercepts TLS, you decide which tunnel tokens it can read. The stack has two components that connect to Anthropic through it: the setup component and the tunnel client.

One exposure comes with interception itself. The forward proxy can read any setup token, and possession of that token is enough to add or revoke a certificate authority (CA) on the tunnel. The open question is whether the proxy also sees the connect token.

**Exempt the tunnel client if you want the connect token hidden.** The forward proxy is then limited to the setup component's requests and its setup token. This choice has two costs. Two hostnames need an exemption, and the exempt connections carry no Tenant Restrictions header, so Tenant Restrictions don't apply to them.

**Inspect all connections only if you trust the forward proxy with both tokens.** Without that trust, don't use this option. The forward proxy needs WebSocket settings. It also gains a capability: after the tunnel client's image trusts the proxy's CA, the proxy can send requests of its own to your MCP servers. Require OAuth on each server.

**Gather the build materials.** If you build images for TLS interception, have these ready:

* Docker
* cosign 3 or later
* A container registry
* Your choice of certificate option
* The forward proxy's root CA certificate, in the copy that your network team holds